The `claude-api` skill, which gives Claude reference material for the Messages API and Claude Managed Agents (beta), is distributed in two ways. It is bundled with Claude Code and needs no installation there. It is also published in the open-source Anthropic skills repository at github.com/anthropics/skills, and from that repository it can be installed in any environment that supports Agent Skills:

```bash
npx skills add https://github.com/anthropics/skills --skill claude-api
```